Kwame builds a chat client that displays interactive panels supplied by Model Context Protocol (MCP) servers. He has hit odd behavior when a panel closes and wonders whether anyone is already working on it. His habit has been to ask around and keep a private list of rumors.

Those panels fall under MCP Apps, the official extension for interactive user interfaces over MCP, and the MCP Apps Working Group tracks its live work on GitHub. The two places are the issue tracker at https://github.com/modelcontextprotocol/ext-apps/issues and the pull requests at https://github.com/modelcontextprotocol/ext-apps/pulls. How apps are torn down is within the group's scope, so Kwame should look through both. His client's own visual design is a different matter: hosts, the applications that run the apps, control their own user experience, and the group leaves those decisions to them.